Managing a Claude Code background session from the shell takes its short ID. To open the session in the current terminal, run `claude attach <id>`; to read recent output, `claude logs <id>`; to end it, `claude stop <id>`. Listing every session needs no ID: `claude agents` opens agent view, a research preview. The ID and these four commands are printed right after launch, with any `--name` value placed after the ID. A `Starting background service…` line can come first when the hosting service wasn't already up. All of this is the output of `claude --bg`.